Priya manages a small real estate fund and already uses Claude for much of her daily work. She wonders whether she can bring property market data into the same place, so that she doesn't have to switch between tools. While browsing the Claude marketplace on claude.com, she finds Yardi Matrix. It is listed there as a plugin, and its page describes it in one line: "Real estate market intelligence from Yardi Matrix." The page has an "Add to Claude" link, which opens in a new tab. For Priya, that answers the first question: Yardi Matrix is a real estate intelligence plugin offered in the Claude marketplace, and it can be added to Claude.